**How to replace the tokens on an MCP OAuth vault credential (Claude API, beta)**

An MCP OAuth credential is a credential stored in a Claude API vault with the auth type `"mcp_oauth"`. These steps replace its stored tokens.

1. Find two identifiers: the ID of the vault that contains the credential and the ID of the credential itself. They fill the path `POST /v1/vaults/{vault_id}/credentials/{credential_id}`.
2. Put the new OAuth access token in `auth.access_token`. It must be 1 to 8192 characters long and free of control characters.
3. Send `auth.expires_at` in the same request. The value is an RFC 3339 date-time and must be in the future. An omitted `expires_at` keeps the stored expiry, so a new access token sent alone carries the old token's expiry.
4. To replace the refresh token as well, set `auth.refresh.refresh_token` (1 to 8192 characters). The `refresh` object also accepts `scope`, the new OAuth scope for refresh requests (up to 8192 characters), and `token_endpoint_auth`. An empty string in `scope` clears the stored scope.

```bash
curl https://api.anthropic.com/v1/vaults/$VAULT_ID/credentials/$CREDENTIAL_ID \
    -H 'Content-Type: application/json' \
    -H 'anthropic-version: 2026-10-21' \
    -H 'anthropic-beta: managed-agents-2026-04-01' \
    -H "Authorization: Bearer $ANTHROPIC_API_KEY" \
    -d '{
          "auth": {
            "type": "mcp_oauth",
            "access_token": "NEW_ACCESS_TOKEN",
            "expires_at": "2027-01-15T10:00:00Z",
            "refresh": {
              "refresh_token": "NEW_REFRESH_TOKEN"
            }
          }
        }'
```

Replace the sample timestamp with the new token's actual expiry. The credential's `mcp_server_url` is immutable, so this request changes the tokens and the expiry while the credential stays tied to the same MCP server URL.